**Troubleshooting: 400 error when resuming a Claude response or injecting a reminder**

*Symptom.* A Claude API application moves from an earlier model to a Claude 4.6 or later model, or to Claude Mythos Preview. Requests that resume a cut-off answer, or that refresh context in a long chat, now return a 400 error.

*Cause.* Those requests end with a prefilled response, a partial assistant message for Claude to continue from. These models reject a prefill on the last assistant turn. Assistant messages elsewhere in the conversation are not the problem and can stay. The code worked before because earlier models continue to support prefills.

*Fix for interrupted responses.* Put the continuation request in the user message and quote the final text of the interrupted reply in place of the placeholder:

```text
Your previous response was interrupted and ended with `[previous_response]`. Continue from where you left off.
```

When the resume logic exists to handle errors or incomplete responses, and starting over carries no user-experience penalty, retry the request instead.

*Fix for reminders.* Some applications used prefills for context hydration, which means periodically refreshing or injecting context, and for keeping Claude consistent in its role. In very long conversations, move those reminders into the user turn. A more complex agentic system has two further options. It can hydrate through tools that contain the context, exposing or encouraging them on a heuristic such as the number of turns, or it can hydrate during context compaction.